# Routing Workflows in Claude Applications

An application built on Claude often receives requests that differ in kind, and each kind calls for its own approach. A **routing workflow** addresses this by sorting the user's input into a category first and then directing it to a processing pipeline specialized for that category.

## Why one prompt falls short

Picture a social media marketing tool that turns a topic into a video script. One user types "programming" and another types "surfing". The programming video should teach, so it needs clear definitions, examples and explanations laid out in a structured way. The surfing video should entertain, so it needs engaging hooks and trendy language, and technical definitions would be out of place. A single generic prompt applied to both topics gives mediocre scripts that miss the style natural to each subject.

## The general shape

A routing workflow has four parts:

1. The user supplies input.
2. A **router**, the component that decides the category, classifies the request. Claude usually plays this role.
3. The input is forwarded to exactly one specialized pipeline.
4. That pipeline does the work with its own workflow, prompts or tools.

In the marketing tool, "programming" would travel down an educational pipeline and "surfing" down an entertainment pipeline. Neither topic passes through both.

## What it costs

Routing asks for more engineering at the start, because the developer has to build several pipelines where a generic design would have only one. That upfront complexity is repaid with significantly better results than a single approach stretched across every request can deliver.